Tomás, a graduate student writing a report on web agents, has a question for his literature review: can a model learn for itself to ignore commands planted on a page, or does some outside filter always have to catch them?

Anthropic's answer appears in "Best practices for computer and browser use with Claude" (May 2026), an article covering Claude Opus 4.6, Sonnet 4.6, Haiku 4.5 and Opus 4.7. Anthropic uses reinforcement learning to build resistance to prompt injection, meaning planted malicious instructions, directly into Claude. During training, Claude is exposed to injected content embedded in simulated web pages and application UIs. It is rewarded when it correctly identifies malicious instructions and refuses to follow them.

Anthropic calls this layer training-time robustness. It makes the model itself the first line of defense, because the model has learned to distinguish legitimate user instructions from adversarial content met during a task.